**Do I have to fill in `agent` on a forked skill? And what values does it take?**

You can leave it out. In Claude Code, a skill with `context: fork` runs in an isolated subagent, and the `agent` frontmatter field names the subagent configuration that does the work. When the field is missing, Claude Code falls back to `general-purpose`.

If you do set it, choose one of the built-in agents, `Explore`, `Plan` or `general-purpose`, or name any custom subagent that you have defined in `.claude/agents/`. A skill that should run in the Explore agent, for instance, carries these two frontmatter lines:

```yaml
context: fork
agent: Explore
```